A Swift developer looking for a general-purpose Anthropic Messages API client needs something other than a Foundation Models provider package. A developer who wants Claude as a server-side language model behind Apple's `LanguageModelSession`, with `respond(to:)`, streaming, guided generation and tool calling, has a match in Claude for Foundation Models. Its scope stops at the provider conformance and its configuration types, and it is a beta whose APIs may change before general availability.